A skill that leaves the score unchanged does not ship in Anthropic's single agent loop kit, a starter kit for moving from a router and subagents toward one agent loop. Before release, the author writes down one score obtained with the skill and a second obtained without it, and follows the instruction "If they match, delete the skill." The skill template in anthropics/single-agent-loop-kit, `skill/templates/skill-template.md`, lists this comparison in its pre-ship checklist under the name "With and without test".